**I pinned the dated Sonnet 4.5 ID, so I'm safe, right?**

*I heard the `claude-sonnet-4-5` alias went away, but my service uses `claude-sonnet-4-5-20250929`. Surely a snapshot keeps working.*

Pinning doesn't help here. Claude Sonnet 4.5 was retired on the Claude API on November 30, 2026, and the retirement covered both identifiers: `claude-sonnet-4-5-20250929` and `claude-sonnet-4-5`. Every request to the model on the Claude API returns an error, whichever of the two names it uses.

Anthropic recommended upgrading to Claude Sonnet 5.5. The November 30 date is specific to the Claude API. If part of your service reaches Claude Sonnet 4.5 through another platform, look up the dates that apply there on the Model deprecations page.